Two situations in the Claude for Government admin portal call for contacting the agency's Anthropic representative. In one, the agency wants Claude's question panel for administrators turned off. In the other, an administrator looks at the top of the organization admin view or the tenant view and finds no button for that panel. The button expected in those two places is labeled **Ask Claude**.